Farah's travel assistant sets extra headers and an abort signal on individual calls. A reply stopped early, and she wonders which of those settings survive when she continues it.

She is using a message thread (beta) in the Anthropic TypeScript SDK, with `resumption` enabled and the `resumption-2026-10-08` beta. On a resume, the params and `headers` of the call that stopped carry over, credentials included. They change only if she passes new ones, calls `thread.update()`, or alters them with a tool runner's `setMessagesParams()`. The API rejects a resume that changes most params, so she leaves them alone where she can.

Headers are not merged: new `headers` replace all of the stopped call's headers, so she passes the full set. The call's `fallback_credit_token` and its other request options, such as `signal`, do not carry over, and she supplies a `signal` again if she wants one.